The Claude Cookbook guide "Text to SQL with Claude", published September 23, 2024, defines Text to SQL as converting human-readable text queries into structured SQL queries, and it lists three things that a good prompt for this job should include. The first is clear instructions for what the model should do. The second is the user's query, written in natural language. The third is the database's schema, meaning its tables and columns, which is there so that Claude knows how to translate the user's question into SQL.